Section 2 of the Anthropic Terraform project's Individual Contributor License Agreement (CLA) v2.2 is titled "Grant of Copyright License". Subject to the agreement's terms and conditions, the contributor grants Anthropic, PBC and recipients of software it distributes a perpetual, worldwide, non-exclusive, no-charge, royalty-free, irrevocable copyright license. The license allows them to reproduce, prepare derivative works of, publicly display, publicly perform, sublicense, and distribute the contributions and such derivative works.